**Linking one server's alerts to another server's actions**

Lucía, an operations lead, has two Model Context Protocol (MCP) servers: one for paging and one for ticketing. She wants a new page to open a ticket, ideally with a ready-made prompt template that fires on each page. She asks her developer which protocol setting connects them.

The MCP Events Extension (SEP-3415, created 2026-10-05, status Final) supplies the paging events, but it has neither piece. It has no cross-server event routing, meaning no mechanism for one server's events to trigger another server's tools. That is an application and orchestration concern. Event-bound prompts, which are prompt templates instantiated when a specific event fires, are deferred to a future version.

Her developer puts the link in their own application: it subscribes to the paging event, and the agent may then call the ticketing server's tool.